**Q: Can a connector's in-chat app tell Claude to do things on its own? I think I tapped "Always allow" on one of its messages and want to undo that.**

The app that an interactive connector displays in a Claude conversation can send Claude a message, but Claude acts on that message only with your agreement. You give agreement in one of two ways: by allowing the message, or by sending it yourself from the message box.

Selecting **Always allow** for an app's messages changes what happens afterward, because Claude can then act on that app's later messages without asking you. To make Claude ask again, open the connector's tool permissions and change the setting there.